While connecting the company's AWS encryption key to Claude, the developer of a hotel booking chatbot receives a chat message containing an IAM role ARN and a note to paste it into the key policy. He should not use it. For customer-managed encryption keys (CMEK) with AWS KMS, only the role ARN published in Anthropic's documentation belongs in the policy, never one sent by email or chat.

The published role is:

```text
arn:aws:iam::915198916910:role/anthropic-cmek-client-us
```

The key policy names this role as the principal in two statements, one allowing `kms:Encrypt` and `kms:Decrypt` and another allowing `kms:DescribeKey`. In both, the principal is written this way:

```json
"Principal": {
  "AWS": "arn:aws:iam::915198916910:role/anthropic-cmek-client-us"
}
```